**Why a personal Claude login does not work on Claude for Government**

Someone who tries a personal Claude account on Claude for Government will not be able to sign in. The reverse attempt fails too, since a Claude for Government account cannot be used where personal accounts sign in. The two kinds of account belong to different hosts: the Claude for Government service runs on its own host, while personal accounts use `claude.ai`.